A membership record showing `implicit: true` appears when a service account is looked up in the default workspace without ever having an explicit membership in it. Once an explicit membership exists, the lookup gives back that record with its assigned role in place of the implicit one. This behavior for the default workspace belongs to the Claude API endpoint `GET /v1/organizations/workspaces/{workspace_id}/service_accounts/{service_account_id}`, called Get Service Account Workspace Member.